A Business Associate Agreement (BAA) affects Enterprise Frontier Safeguards (EFS, beta) on Claude models on Google Cloud (Google managed) in one of two ways, depending on who signed it with your company.

- **BAA with your cloud provider:** it doesn't make EFS usable for traffic that includes protected health information (PHI). That traffic must not use EFS.
- **BAA with Anthropic:** EFS is not currently available for your organization on this platform.

The first rule limits which traffic may use EFS, while the second concerns whether the organization can get EFS at all.